**Is Managed Agents generally available yet, and can I use it outside the Claude API?**

Claude Managed Agents is still in beta, and its beta header is `managed-agents-2026-04-01`. You are not limited to the first-party API, though. The beta is offered on four platforms: the Claude API, Amazon Bedrock, Claude Platform on AWS, and Claude Models on Google Cloud (Anthropic managed). Its status is beta on every one of those four, so moving from one platform to another does not get you a generally available version. Amazon Bedrock and Claude Platform on AWS count as two separate platforms, and both carry the Managed Agents beta.